`extra_usage` is the object that holds the amounts of the active spend limit in an LLM gateway's response to Claude Desktop's `GET /api/oauth/usage` request. All five of its fields are required: `is_enabled`, which must be `true`; `monthly_limit`; `used_credits`; `utilization`; and `currency`, a three-letter code in capitals. If a field is missing or malformed, users don't see the spend limit.

```json
"extra_usage": {
  "is_enabled": true,
  "monthly_limit": 50000,
  "used_credits": 27140,
  "utilization": 54,
  "currency": "USD"
}
```